**The Four Conflicts Statuses in `/matter-intake`, Compared**

The `/matter-intake` skill in the litigation-legal plugin (Anthropic's claude-for-legal repository) gives every new matter one of four conflicts statuses. Each affects the intake differently. In the table, `matter.md` is the narrative intake file, `history.md` is the event record and `_log.yaml` is the portfolio log.

| Status | Effect on intake | What goes with it |
|---|---|---|
| `cleared` | Intake proceeds. | No further condition applies. |
| `pending` | Intake proceeds. | Outstanding conflicts are flagged prominently in `matter.md` and the log row, and resurface on every `/matter-update` and in `/portfolio-status` until resolved. |
| `waived` | The status is rare and requires a conflict-waiver rationale. | The skill captures that a waiver exists, who signed it and where it lives, but does not write it. |
| `not-run` | Intake stops at a hard gate. | No `matter.md`, `history.md` or `_log.yaml` entry is created until the user picks a path. |

Three paths lead out of `not-run`: run conflicts now, mark them pending with an owner and due date, or bypass them with a documented rationale. "I'll do it later" is not accepted, and the chosen path goes into the record.

Alongside the status, the check records the method, which must match what the practice profile (the plugin's `CLAUDE.md` configuration file) declares: `corporate-legal | outside-counsel | system-check | informal | other`. It also records who cleared the matter, the cleared date as YYYY-MM-DD, notes on anything flagged but cleared, and the names and entities checked against. That last list may be thin, but it can't be "no".